Claude in Chrome needs two things in place before it can build a product comparison. First, it has to know the candidates: either name the products to Claude or open each product page in its own browser tab. Second, the user must be logged into Google Docs, because that is where Claude drafts the comparison. After that, Claude moves between the tabs by itself, so everything simply has to be accessible in the browser. The extension is available to paid plan subscribers.